**Zoom plugin upgrade checklist: the final step**

The upgrade checklist in the Zoom plugin, a partner-built Claude plugin in Anthropic's knowledge-work-plugins repository, has five steps for the Zoom Meeting SDK React Native wrapper. The fifth and last is to re-validate the Android and iOS setup requirements from the docs. The checklist names three areas to review: permissions, min/target SDK, and pod/gradle notes. This step comes after the file comparisons and the smoke tests.